**Separating a hook's behavior from its trigger**

Setting up an automatic action around tool calls in the Claude Agent SDK means answering two questions: what should happen, and when. The Claude Cookbook chief of staff example answers them in separate places. Its behavior is written as a script, such as `report-tracker.py`, stored in `.claude/hooks/`. Its trigger, meaning the event and the tool calls to watch, goes into the hook configuration in `.claude/settings.local.json`.